**A web page in my Cowork project isn't updating**

*Claude edited a page I had open, but I still see the old one. Bug?*

Probably not. With Claude Desktop on an organization's own model provider and the project coordinator on, a page opened from the project's **Files** or Claude's message normally refreshes by itself. If you clicked in it, it stays put, since it may hold something you typed, and the file may be marked **Out of date**. Once Claude is done or waiting for your answer, clicking or typing in the message box shows the new version. If you typed in the page, the old version remains.

**Reload** shows the new version at any time, but what you did in the page is then lost.